# Worked Example: One Week of Contract Intake in Claude Cowork

A revenue accountant has two signed documents for week 17 of 2026, `Northwind-MSA-executed.pdf` and `Helio-order-form-3.pdf`. She follows contract to ledger extraction, the Claude Academy use case for finance teams in which Claude Cowork pulls ASC 606 fields from contracts into a revenue recognition (rev-rec) intake sheet and flags exceptions ahead of the general ledger.

**Connecting systems.** She adds a connector for each tool Claude should use, and permissions and access remain under her control. With Ironclad connected, Claude can read executed contracts directly from the contract lifecycle management system (CLM), amendments and order forms included. With NetSuite connected, Claude can check what has already been booked for Northwind and Helio and populate the rev-rec schedule.

**Creating a project.** Because contracts will keep arriving after this week, she creates a project from her rev-rec folder. The accounting policy, the field list and the standard-deal patterns now stay attached.

**Running the batch.** With `Revenue / Intake / 2026-W17` selected in Cowork's chat bar, she sends:

```
Extract the ASC 606 fields (performance obligations, standalone selling price, contract term, billing schedule, variable consideration) from every executed contract into the rev-rec intake sheet, and flag any that don't match a standard pattern for my review before booking.
```

The words "every executed contract" set the scope. Claude handles both documents in a single pass instead of waiting for her to submit each PDF, so one intake sheet covers the week.

**Reviewing.** She opens the populated sheet and the exception list. Any contract that Claude flagged waits for her review before it is booked.